The `workspace_id` field names, by its `wrkspc_...` tagged ID, the workspace that a token minted by Workload Identity Federation (WIF) on Claude Platform is scoped to. It belongs in the `POST /v1/oauth/token` body, and the Anthropic SDK reads the equivalent setting from `ANTHROPIC_WORKSPACE_ID`. Whether it is mandatory depends on the federation rule. A rule enabled for all workspaces, or for more than one, requires it. A rule bound to a single workspace does not, and when the field is absent the server selects that rule's sole enabled workspace.

```bash
export ANTHROPIC_WORKSPACE_ID="wrkspc_..."
```